# Architecture decision record: caller settings for a sales assistant's tools

**Context.** A sales assistant on the Claude API uses `claude-opus-5-6` and two custom tools: `query_database`, which returns many rows, and `send_summary`, which is used once per conversation. The team wants programmatic tool calling, in which Claude writes code that calls tools inside a code execution container, for the database work. The feature requires tool version `code_execution_20260120` or later.

**Decision.** The `allowed_callers` field names the contexts that can call a tool, and each tool gets exactly one.

```json
{
  "name": "query_database",
  "description": "Execute a SQL query against the database",
  "input_schema": {
    // ...
  },
  "allowed_callers": ["code_execution_20260120"]
}
```

This value guides Claude to reach the tool only from within code execution. The same request's `tools` list also contains `{"type": "code_execution_20260120", "name": "code_execution"}`, since the code needs that tool in order to run. The `send_summary` definition omits the field and so receives the default, `["direct"]`, which guides Claude to call it directly.

**Alternative rejected.** The API accepts `["direct", "code_execution_20260120"]`, which would let Claude call the database either way. The recommended practice is a single caller per tool, because it gives Claude clearer guidance on how best to use that tool.

**Consequences.** Neither setting is a hard API-level block. The field shapes how a tool is presented to Claude and is validated against `tool_choice`, and Claude is strongly guided to respect it, yet a direct call remains possible. Two obligations follow for the team:

- The client handles a direct `tool_use` block for both tools, including `query_database`.
- No access rule depends on `allowed_callers`, which must not be treated as a security boundary.